# Flashcards: model switches and preserved thinking on the Claude API

Background for all cards: a replayed `thinking` block passes a model check (whether the current model reads it) and then a prefix check (whether the earlier conversation is unchanged).

**Card 1.** *An older model's turns show `model_binding_mismatch`. Is the harness at fault?*
No. That model simply cannot read the earlier blocks. Only a prefix break, which means that the history was edited, is a harness bug. Report the drops as "reasoning lost by routing", with conversations and turns affected, beside the prefix breaks so that the product owner can decide.

**Card 2.** *What does `predecessor_missing` after a switch suggest?*
Thinking blocks were removed from the middle of the history, by stripping or by rebuilding from what each model was shown. The API omits unreadable blocks without help, so the stripping should stop. It destroys the reasoning permanently.

**Card 3.** *With per-model prompts or tool sets in `"error"` mode, what happened between Claude Sonnet 5.5 and Claude Opus 5.5 on 2026-12-16?*
Sonnet 5.5 to Opus 5.5 returned a 400 at the switch. Opus 5.5 to Sonnet 5.5 and back returned a 400 at the return. Both failed on Sonnet 5.5's block. `"drop_block"` mode drops only the other model's blocks.

**Card 4.** *Can Claude Sonnet 5 take a `tool_addition`?*
No. The Mid-conversation system messages page doesn't list it, and `tool_addition`, `tool_removal` and `clear_at` come with those `role: "system"` messages.

**Card 5.** *When does the request-diff script `prefix_diff.py` over-report with per-model `system` or `tools`?*
It passes a round trip through a non-checking model (identified by Claude API ID) whose return undoes the change. Otherwise it flags the first switch, and a return replaying the other model's new blocks, even where the API accepts them. The probe confirms.